**Our events team wants to manage wallpapers and virtual backgrounds on Zoom webinars through the API. What permissions map to that?**

The Zoom plugin's granular scopes reference, in Anthropic's knowledge-work-plugins repository, lists these webinar branding scopes. Getting a webinar's session branding uses `webinar:read:branding`. For wallpaper, uploading uses `webinar:write:branding_wallpaper` and deleting uses `webinar:delete:branding_wallpaper`. For virtual backgrounds, uploading one uses `webinar:write:branding_virtual_background`, while setting the webinar's default virtual background uses `webinar:update:branding_virtual_background`. So uploading a background and making it the default fall under different actions, `write` and `update`. Each of these five scopes is also listed with `:admin` and `:master` variants.